An editor at a publishing house, Camille, starts moving her personal Claude account into the company's Team workspace, and the process fails. Impatient to be done with two accounts, she eyes the other button on the screen and considers sorting out the missing chats afterward.

That other button is "Start fresh," and it is the wrong response to a failed migration. Start fresh closes the personal account without moving anything and can't be undone, so whatever hasn't moved yet wouldn't move at all.

The correct sequence for a failed move to a Claude Team or Enterprise organization is short. First, Camille tries the move again. If it fails a second time, she contacts Support. While she waits for help, she leaves Start fresh alone, so that her remaining manuscripts and chats still have a chance to move.